**Where a Managed Agents agent can edit files and leave results**

An agent in a Claude Managed Agents session cannot change a mounted file in place, because mounts sit on a read-only path. The working pattern has three locations. Edits happen on a copy in a writable directory, for example `/tmp` or `/mnt/user`. Results that the developer wants back afterwards are written to `/mnt/session/outputs/`. The originals stay under `/mnt/session/uploads/<mount_path>`. A task message can spell this out: copy both files into `/mnt/user`, iterate on `calc.py` there, then write the finished version to `/mnt/session/outputs/calc.py`.